A help-desk agent has a fixed set of tools, but ticket search should become available only partway through a chat. The developer rebuilds the `tools` list at that point, which on Claude models with preserved thinking can invalidate earlier thinking and cause a 400 error.

When all tools are known at the start, declare every one on the first Claude API request. Mark the ones to offer later with `defer_loading: true`, which keeps them out of Claude's context for now. To offer or withdraw a tool, name it in a `tool_addition` or `tool_removal` block of a system message:

```json
{
  "role": "system",
  "content": [
    {
      "type": "tool_addition",
      "tool": { "type": "tool_reference", "name": "search_tickets" }
    }
  ]
}
```

This is in beta. Send either the `inline-tools-2026-09-15` header or the `mid-conversation-tool-changes-2026-07-01` header. Keep at least one tool undeferred, or the request can get a 400 error.